# Questions an admin hears about Claude Code spend limits

**"My spend limit message ends with a time. Must someone raise the limit?"**

No. When one of the plan's usage windows is what ran out, Claude Code adds that window's reset time to the spend limit message, for example `· your session limit resets 3:45pm`. Access comes back at that time with no change to the limit. The `/usage` command lists the plan's windows and the reset time of each.

**"Which team does `You've hit your team's shared budget` mean?"**

The message doesn't identify it. A shared budget is a pooled amount that an admin assigned to a group the user belongs to. The message directs the user to ask their admin, who raises it at https://claude.ai/admin-settings/usage.

**"A session in Slack says `You've hit your channel's monthly spend limit`. Is the whole organization out of budget?"**

Not necessarily. That limit belongs to the single Slack channel in which the session runs, so budget may remain outside the channel. Raising it takes an org owner or the channel's manager, working in the channel's Claude settings on claude.ai.

**"I see `spend limit reached` in lowercase. Is that the same as the monthly limit?"**

It is a separate limit. For a user who connects through a Claude apps gateway, the lowercase message reports a cap set by the gateway's operator. `You've hit your monthly spend limit` concerns usage credits, the additional usage that paid plans can buy, whereas the lowercase message is a matter for whoever operates the gateway.